**Q: Do I need to enable clicks, typing and so on one by one when I add the computer toolset to a Claude API request?**

No, it works the other way around. The computer toolset (`computer_toolset_20260801`) bundles 17 member tools, which are the individual actions such as `screenshot`, `left_click` and `type`. Every one of them starts out enabled, and that includes `zoom`. A bare `{"type": "computer_toolset_20260801"}` entry therefore exposes all 17.

To remove a member, add the optional `configs` map, keyed by member name. This entry turns `zoom` off and leaves the other 16 on:

```json
{"type": "computer_toolset_20260801", "configs": {"zoom": {"enabled": false}}}
```

Your application executes these actions, so compare the members with what your executor implements.